An application that needs fallback behavior while calling Claude in Amazon Bedrock has to handle it on the client. The reason is that Amazon Bedrock's `bedrock-mantle` endpoint does not support server-side fallback. When Messages API code is ported to `bedrock-mantle`, any reliance on the server-side mechanism, the `fallbacks` parameter, should be replaced with the client-side fallback pattern.